**Handing work to Claude from a Slack message**

A person who wants to assign Claude a task without leaving Slack writes a message such as this one:

```text
@Claude learn what you can about my role from this workspace, then tell me three tasks you could take off my plate this week.
```

Claude does the work in that thread and posts its answer there. No setup falls on the person asking. The conditions are that Claude is present in the channel and that an admin hasn't limited who may invoke it. The product behind this behavior is Claude Tag.